**Finding a subagent's thread before streaming it**

Opening a subagent's stream in Claude Managed Agents (beta) requires the ID of its thread. With the Python SDK, list all threads in the session and keep those that have a parent, since child threads do and the primary thread does not. The listing call is `client.beta.sessions.threads.list`, and the value to test is `parent_thread_id`, where null (`None` in Python) identifies the primary thread.

```python
for thread in client.beta.sessions.threads.list(session.id):
    if thread.parent_thread_id is not None:
        print("child thread:", thread.id)
```